Students on a thesis-feedback platform keep one thread open for an entire semester on Claude Sonnet 5.5. The migration to Claude Sonnet 5.6 includes a revised system prompt and an updated citation tool, and the developer intends to apply both to every thread overnight.

Existing threads would be at risk. When `thinking` blocks are sent back, Claude Sonnet 5.6 checks that the system prompt, tools and earlier messages before them are unchanged, and this prefix check also covers blocks produced by Claude Sonnet 5.5 and Claude Haiku 5.5. System prompt and tool changes belong in new conversations.

A running thread that needs an edit, or already has one, can finish on Claude Sonnet 5.5 or have its failing blocks dropped. Dropping requires the `thinking-binding-controls-2026-08-01` beta header and this setting until the conversation ends:

```json
"thinking": {
  "type": "adaptive",
  "block_binding": { "prefix_mismatch_behavior": "drop_block" }
}
```

It is a stopgap, because dropping blocks can raise output tokens.